**Can Sealed Safety Data stay in Anthropic's storage so we can skip creating a bucket?**

No. Enterprise Frontier Safeguards (EFS), which is in beta, requires customer-owned storage for Sealed Safety Data. That means a bucket in your own cloud account, on Amazon S3 or Google Cloud Storage, in place of Anthropic-managed storage.

Sealed Safety Data is the category made up of prompts, responses, and model reasoning, all encrypted in Anthropic's format. Owning the bucket doesn't make it readable: your team can't read Sealed Safety Data even in storage you own, because it exists for automated safety monitoring. The copy of a prompt and response meant for your team to read is a different category, the Transcript.